**Q: I assumed that once I use the built-in browser in Claude Cowork, Claude is automatically signed in to all the sites I'm logged into in my normal browser. Is that right?**

No. The Cowork built-in browser, which runs inside the Claude Desktop app, is kept separate from the browsers you use yourself. Because of that separation, Claude doesn't see your logins unless you decide to import them. The option that does use your existing sign-ins is Claude in Chrome, an extension that lets Claude work in your own Chrome browser with the accounts you're already signed in to. On Team and Enterprise plans, your organization controls which of the two is available.